**Oral calibration in deposition-prep**

The deposition-prep skill in Anthropic's litigation-legal plugin treats a deposition outline as oral advocacy rather than written, because the outline is read aloud in real time. It advises picking the 3-4 topics that actually matter instead of trying to cover everything. A 200-question outline on a 4-hour deposition, it explains, makes the lawyer skim, and skimming is how lines of questioning get lost mid-sequence. When an outline is long because the record is deep, Claude is told to say so and to flag where the lawyer should collapse it.